**Zero `cart_` IDs after walking every chat. Did my crawl fail?**

*I looped over all messages from the Compliance API and gathered each `artifacts` entry. Users definitely had Claude build things in those chats.*

The crawl can be correct and still find none. An artifact that Claude creates in a chat can be a code artifact, identified by the ID prefix `cart_`, and code artifacts are not in the `artifacts` array that Get chat messages returns.

Add a second step that calls List code artifacts, which does return them. That listing has one limit to plan for: it does not identify the chat that each code artifact came from. Store those results as their own set instead of nesting them under a conversation. The chat endpoints are available only to Claude Enterprise organizations.